# Coordinates versus element references in the Messages API browser toolset

Pointer and scrolling actions in the Claude Messages API browser toolset point at the page in one of two ways.

A `BrowserCoordinateTarget` is a point in the viewport. It has `type: "coordinate"`, an `x` counted in pixels from the left edge and a `y` counted in pixels from the top edge. Neither number can be below 0, and both use the same frame as a full-viewport screenshot.

```json
{ "type": "coordinate", "x": 320, "y": 180 }
```

A `BrowserRefTarget` names a page element through a reference that an earlier `read_page` or `find` result supplied. Such a reference is scoped to the tab that produced it, and navigation or a major re-render makes it stale.

```json
{ "type": "ref", "ref": "ref_7" }
```

A third type, `BrowserClickTarget`, is the union of the two and accepts either form. Which type an action declares decides what it can be given:

| Action | What it does | Target type | Coordinate | Reference |
|---|---|---|---|---|
| `hover` | Moves the cursor without clicking | `BrowserClickTarget` | Yes | Yes |
| `scroll_to` | Scrolls an element into view | `BrowserRefTarget` | No | Yes |
| `left_click_drag` | Presses at `from`, drags to `target`, releases | `BrowserCoordinateTarget` for both | Yes | No |
| `left_mouse_down` | Presses and holds the left button | `BrowserCoordinateTarget` | Yes | No |

The `scroll_to` action works only with references and also accepts an optional `tab_id`. The two drag-related actions work only with coordinates: `left_click_drag` needs a point for each end, and `left_mouse_down` is paired with `left_mouse_up` to perform a custom drag. Of these four actions, `hover` alone takes both kinds.